SEP-2577, created on 2026-04-14, sets the point at which the Model Context Protocol (MCP) features Roots, Sampling and Logging become deprecated. The deprecation starts in the specification version that includes the SEP, which the proposal expected in June 2026. The three features remain fully functional in every specification version that is released within one year of that version's release.